# How to Release a Specific Version of the Claude Agent SDK for Python

A manual release is the route for publishing `claude-agent-sdk` under a version number of your choosing, for example a minor or major bump, or changes that do not involve bumping the bundled Claude Code CLI.

**Before starting**

The release process in anthropics/claude-agent-sdk-python depends on two secrets:

- `ANTHROPIC_API_KEY` is used to generate the changelog and to run the e2e tests.
- `DEPLOY_KEY` is the SSH key that allows direct pushes to `main`.

No PyPI secret is on that list. The upload uses PyPI trusted publishing, so it needs none.

**Steps**

1. In the repository, open **Actions → Publish to PyPI**, which is the `publish.yml` workflow, and click **Run workflow**.
2. Enter the version without a leading `v`. To release version 0.2.0, type `0.2.0`.
3. Wait for the checks. The workflow runs the full test suite on Python 3.10–3.13, along with lint checks.
4. On success, the workflow calls the reusable `build-and-publish.yml`. It checks the version first, and then builds, publishes, pushes, tags, and creates a GitHub Release.

**A refusal to watch for**

PyPI caps the project's total size at 150 GiB, a cap that was raised from 50 GiB in pypi/support#12262. If the release would push the project past 95% of that figure, the publish job refuses it. The refusal comes before any file is uploaded.